**Keeping users' plugins when a marketplace gets a new home**

An administrator of Claude Desktop on 3P who wants to serve the same plugin marketplace from another source, and keep plugins installed, starts by updating all devices to version 3.6556.1 or later. The catalog file at the new location, `marketplace.json`, must reuse the old marketplace `name` and the old plugin names. The switch then happens in one configuration change to `allowedPluginMarketplaces`: the old entry is deleted and the new entry is added with `expectedName`. For a marketplace named `acme-internal`, `expectedName` is `acme-internal`, in exactly that letter case, and it stays set after the move.